The MCP server's `401` response is the first place Claude looks for scopes to register, and `scopes_supported` in the server's protected-resource document applies only if the `401` names none. This holds for dynamic client registration on a Claude Enterprise MCP tunnel connector that has **Tunnel OAuth configuration** turned on. Compare the list you want Claude to request at sign-in against those scopes. A scope outside them calls for your own OAuth client, because everything in **Requested scopes** must be among what Claude registers.